**How many MCP client betas belong in a tunneled request?**

One. Seeing three dated values listed as required for MCP tunnels (Claude Platform's research preview link to private Model Context Protocol servers) can suggest that a Messages API request should stack them all in the `anthropic-beta` header, but the list is a choice among `mcp-client-2025-11-20`, `mcp-client-2026-09-15` and `mcp-client-2026-11-21`. A Python SDK call to `client.beta.messages.create` therefore meets the requirement with a single-item list such as this argument:

```python
betas=["mcp-client-2026-09-15"]
```